**Q: I'm done experimenting with the Sentry triage quickstart for Claude Managed Agents. I assume I have to clean up each resource and local file by hand?**

No, the quickstart includes a script for that. `teardown.py`, in `managed-agents/sentry` of the anthropics/claude-quickstarts repository, archives everything, clears the deployment ID from `.env`, and removes `claude-lock.json`, the file in which `ant apply` recorded the IDs of the agent, environment and vault.

If something behaves unexpectedly along the way, read `skill.md` in the same directory. It contains the mental model, the gotchas, a setup checklist and debugging notes. Check your package version too: the quickstart requires `anthropic` version 2.0.0 or later.